A temporary file and a background job are how a sailing school's developer follows a lesson-planning agent: one process appends to the file while another polls it. Stale files pile up after each run.

The interactive session loop of the `ant` CLI needs no such file. Process substitution holds the Managed Agents event stream on a file descriptor, which the script reads line by line and closes afterwards. The loop needs `ant` 2.14.1 or later and `jq`.

```sh
exec {stream}< <(ant beta:sessions:events stream --session-id "$SID" --format jsonl)
sleep 1
# send the first message with: ant beta:sessions:events send
while IFS= read -r -u "$stream" event; do
  case $(jq -r .type <<<"$event") in
    session.status_idle|session.status_terminated) break ;;
  esac
done
exec {stream}<&-
```

The first `exec` opens the descriptor before anything is sent, `read -u "$stream"` takes one event per pass, and `exec {stream}<&-` closes the descriptor once the loop ends.